Keeping MCP server secrets out of an agent definition is the purpose of per-session credentials in Claude Managed Agents, where Model Context Protocol (MCP) connector support is in beta. The agent states which MCP servers it uses. A session then provides the credentials for them by pointing to a vault. The Messages API works differently: there the developer passes an OAuth token as `authorization_token` in `mcp_servers` on each request.